**Just confirming: in Zoom Cobrowse, the person sharing their browser gets `role_type` 1 and the support rep gets 2?**

Yes, that is the right way round. The Cobrowse SDK authorization reference in the partner-built Zoom plugin, found in Anthropic's knowledge-work-plugins GitHub repository, defines two role types, set through the numeric `role_type` claim in the payload of each participant's JWT (JSON Web Token):

| Role | Value | Who it is |
|---|---|---|
| Customer | 1 | User sharing their browser |
| Agent | 2 | Support staff viewing the session |

A token issued for the person whose browser is being shared therefore contains `role_type: 1`, and a token issued for the support staff member watching contains `role_type: 2`.